# Team coding rules for message thread code

Scope: any code using an Anthropic SDK's helper for message threads, a beta (header `message-threads-2026-08-12`) in which the API keeps the conversation briefly and each turn uploads only new messages.

**Rule 1. Finish or end every stream.** The helper records a response at `message_stop`. Code that stops reading sooner must end the stream so the thread can take its next turn. Python leaves the `with` block. TypeScript leaves the loop or calls `abort()`. Go calls `Close`. Java, PHP, and Ruby call `close()`. C# disposes of the enumerator, which leaving `await foreach` does.

**Rule 2. Never use the last-message accessor to detect a refusal.** In Go, `thread.LastMessage()` after `thread.SendStreaming(ctx, params)` returns the prior turn's response when the new turn was refused, or nothing on a first turn. Java's `thread.lastMessage()` and PHP's `$thread->lastMessage()` do the same. Check the stream's events.

**Rule 3. Audit params before reusing them.** A new thread started from `thread.params` resends messages exactly as given, so count the `cache_control` breakpoints and stay within 4. Pass the request options again unless the code is Ruby.

**Rule 4. State it at creation when a tool runner should not use a thread.** The beta tool runner uses one by default. The opt-outs are:

| SDK | Opt-out |
| --- | --- |
| Python | `tool_runner(..., thread=False)` |
| TypeScript | `toolRunner({ ..., thread: false })` |
| C# | `ToolRunner(parameters, tools, thread: false)` |
| Go | `BetaToolRunnerParams{DisableThread: true}` |
| Java | `ToolRunnerCreateParams.builder().thread(false)` |
| PHP | `toolRunner(..., thread: false)` |
| Ruby | `tool_runner(..., thread: false)` |